**I wrote "only flag important problems" in my review prompt for Claude Opus 4.8. I do want it to filter, so what's wrong with that?**

"Important" is a qualitative term, and it leaves the model to decide where the bar sits. Claude Opus 4.8 might find a bug and then withhold it because it judged the bug to be under your bar. When you want the model to filter its own findings in a single pass, replace the adjective with a concrete reporting threshold. For example:

```text
report any bugs that could cause incorrect behavior, a test failure, or a misleading result; only omit nits like pure style or naming preferences.
```

This version names the consequences that make a finding reportable and also names the narrow category that may be skipped.